**When I update a Managed Agents agent on Amazon Bedrock, I have to resend the whole configuration, right? Otherwise the fields I skip get wiped?**

No. Every body parameter of the Update Agent endpoint (`POST /anthropic/v1/agents/{agent_id}`, beta) for Claude Managed Agents on Amazon Bedrock is optional: `description`, `mcp_servers`, `metadata`, `model`, `multiagent`, `name`, `skills`, `system`, `tools` and `version`. A configuration field that you leave out keeps the value it already has, so this body changes only the description:

```json
{"description": "A general-purpose starter agent."}
```

Two things need care. Fields marked as full replacements, such as `tools`, `skills` and `mcp_servers`, are overwritten entirely when you do send them. And `version` is a concurrency check, so omitting it makes the update apply unconditionally.